**What share of our Claude API output bill is the model's thinking? Everyone on my team says that's unknowable.**

It can be metered directly. Look at `usage.output_tokens_details.thinking_tokens` on the response, which counts the tokens spent on thinking for that request. The condition is that the response has to carry the field, so check your logged responses for it and don't assume every one includes it. Where it is present and your app logs `response.usage` per request, a representative day of logs gives you thinking spend as a measurement at no API cost. Where it is absent, you don't have this direct meter, so mark any thinking figure in your report as an estimate.